**Q: My cleanup script runs fine by hand but gets cut off when Claude Code runs it on exit. Is there some time limit?**

There is, and it's short. If the script is registered as a `SessionEnd` hook, the event that fires when a Claude Code session ends, its default timeout is 1.5 seconds. That limit covers more than quitting: it's also in force when you run `/clear` and when you move to another session with interactive `/resume`. A script that needs longer than 1.5 seconds won't get to finish under the default. To extend it, either set `timeout` in that hook's configuration or set the `CLAUDE_CODE_SESSIONEND_HOOKS_TIMEOUT_MS` environment variable, in milliseconds.